Two acquaintances compare drafts from the same privacy tool. Ines, an attorney, sees a formal heading at the top of hers. Kwame, a privacy program manager at another company, gets drafts written as research, with prompts to check with a lawyer. They wonder why the results differ.

The difference comes from one setup answer. In the privacy-legal plugin from Anthropic's claude-for-legal GitHub repository, the `cold-start-interview` skill asks who uses the plugin day to day, and that role feeds every skill's work-product header and output framing. A lawyer gets the header "ATTORNEY WORK PRODUCT." A non-lawyer gets research framing and attorney-review checkpoints before legally consequential steps.

The interview records the role under `## Who's using this` in `~/.claude/plugins/config/claude-for-legal/privacy-legal/CLAUDE.md`, and updates `## Outputs` so the header is conditional on role.